Claiming a task, spotting overlapping work, finishing the task and handing it to a teammate are all done with one tool in KoalaFix, the Claude marketplace connector for shared team memory: `work`. A different need is seeing what is waiting on oneself or the team, along with each item's owner and how it closes. KoalaFix meets that need with the tool named `open`.